Every request in a sailing race planner's test suite succeeds, so its developer concludes that finished route optimizations can be attached to whatever request goes out next. The planner runs on `claude-opus-5-6`, handles `optimize_route` as an async tool, and uses a server tool as well.

A successful request doesn't prove the timing is right. With async tools on the Claude Messages API, the application first answers a slow call with `status: "running"` and sends a late result afterward. If that late result goes out with a response whose `stop_reason` is `pause_turn`, paused on a server tool or MCP connector call, the API accepts it and returns no error. Claude might treat the route as text in the other tool's output, tell the user, and wait.

The tests should check the order instead: the paused response goes back with no `user` message after it, and the late result follows the next response that isn't paused.